**Calling an unhosted MCP server's tools**

A developer can watch Claude call a new tool before the MCP server that provides it is hosted anywhere. The requirement is that the client and the server share one machine. Claude Code meets it: the command-line tool runs on the developer's computer, so it reaches a server started there with `node server.mjs` and listening on `http://localhost:3000/mcp`. With the server registered as `quickstart` and still running, `claude mcp list` reports:

```text
quickstart: http://localhost:3000/mcp (HTTP) - ✔ Connected
```

Connectors added by URL on claude.ai, in the Claude desktop and mobile apps, or in Cowork can't use such an address.